An operator who has just configured SMTP for self-hosted Claude Managed Agents in a Kubernetes cluster will want to see mail go out before turning on risk detection, the feature that sends the alerts. The test runs inside the server's deployment and targets one address at a time. The names below can differ if `earlierNames: true` appears in your values file. Swap `user@example.com` for the address you're testing, then call `check-mail` through `kubectl`:

```bash
kubectl -n cma-server exec deployment/cma-server -- /usr/local/bin/cma-server check-mail \
  -config /etc/cma-server/config.yaml -to user@example.com
```